**Telling raw content blocks apart in Rust**

Content blocks from the Messages API are stored as untyped `serde_json::Value`s in the Rust tutorial client for the Model Context Protocol (MCP), so finding out what kind of block one is means reading its `type` key. A single chain does this and falls back to an empty `&str` if the key is absent:

```rust
block.get("type").and_then(Value::as_str).unwrap_or_default()
```

The client wraps that expression in a helper taking `block: &Value` and returning `&str`, and the helper's name is `block_type`.